**Who decides whether an entity must qualify in another state**

Whether foreign qualification is required in a state turns on facts about business activity, and under Anthropic's claude-for-legal entity-compliance skill that determination stays with the attorney. What Claude contributes is a list of states where the company has offices or employees but where the tracker shows no entity as foreign qualified. The list is a flagged question, and the attorney has to confirm actual operational presence in each state. It appears under potential gaps in the health audit of the corporate-legal plugin, produced by `/corporate-legal:entity-compliance --audit`.